Mei has three chores waiting on her open-source project: update the docs, fix a flaky test and rename a module. Her habit is to make a separate local worktree for each and babysit them one at a time.

Claude Code cloud sessions remove that juggling. When she submits a task at claude.ai/code, Claude clones the selected repositories, runs her setup script if the cloud environment has one configured, and starts working. A cloud environment is the saved configuration that controls network access and what runs when a session starts.

Every task gets a session and a branch of its own. Mei submits the docs update, then the test fix, then the rename, without waiting for the previous one to finish. Each session counts toward her plan's usage limits.